**Q: New to this. My agent usually asks the advisor once at the start and once at the end. Should I turn on `caching` for it?**

Leave it off for that pattern. The advisor tool on the Claude Messages API (beta, type `advisor_20260301`) lets a faster executor model consult a higher-intelligence advisor model during a task, and its `caching` option should be enabled only for conversations where you expect three or more advisor calls. Two consults, one for the plan and one for a final check, fall below that threshold.

If some of your conversations are longer jobs in which the executor is likely to return to the advisor at least three times, enable `caching` for those and keep it disabled for the short ones.